Claude Cowork brings the agentic architecture of Claude Code to knowledge work beyond coding, with no terminal required. It is designed for complex, multi-step work that benefits from file access and extended execution time. Typical jobs include file and document management, research and analysis, document creation, and data analysis. Rather than responding to prompts one at a time, Claude takes on the whole task and executes it on your behalf. Cowork is available on paid plans: Pro, Max, Ultra, Team, and Enterprise.